**I set MIN_ROUNDS on a /math-proof:siege run, so I assume it can't finish before that round no matter what. Right?**

It can finish earlier, but only under a strict condition. In the math-proof plugin's `siege` skill, the judge (the sub-agent that plans each round) keeps a ledger of claims marked PROVED, REFUTED or OPEN. Before round MIN_ROUNDS it may conclude only when that ledger holds the headline goal settled, as a PROVED or REFUTED line tagged [GOAL] and written in the form "PROVED: [GOAL] …", together with at least two PROVED lines tagged [AUDIT]. Each [AUDIT] line is a certification from a separate query that checked the written proof. If the ledger does not yet qualify, the judge composes another wave of queries.